On Google Cloud (Anthropic managed), the beta `mcp_oauth_validate` endpoint tests a vault's MCP OAuth credential against its MCP server through a POST to `claude.googleapis.com`. The URL includes the project, `locations/global`, the workspace ID and `invoke` ahead of the `/v1/vaults/...` path. Authentication is a bearer token printed by `gcloud`, and the request also sends `Content-Length: 0`, the API version and the Managed Agents beta header.

```bash
curl https://claude.googleapis.com/v1/projects/$ANTHROPIC_GOOGLE_CLOUD_PROJECT/locations/global/workspaces/$ANTHROPIC_GOOGLE_CLOUD_WORKSPACE_ID/invoke/v1/vaults/$VAULT_ID/credentials/$CREDENTIAL_ID/mcp_oauth_validate \
    -X POST \
    -H 'Content-Length: 0' \
    -H 'anthropic-version: 2026-10-21' \
    -H 'anthropic-beta: managed-agents-2026-04-01' \
    -H "Authorization: Bearer $(gcloud auth application-default print-access-token)"
```